A plant director wants to know how to tell whether the sourcing work is getting faster, and whether new suppliers will be qualified sooner. The supplier-quote-request skill in the Claude for Manufacturing plugin (anthropics/claude-plugins-official) names two metrics: buyer hours per sourcing event, and time from sourcing trigger to RFQ issued. The second is the latter segment of Chain 5's escape-to-RFQ metric, starting where the `root-cause-capa` segment ends. Claude records `rfq_issued_at` in the skill's own sourcing record when the buyer says the package went out, and not back onto the supplier-caused flag, which is an inbound payload the skill consumes rather than writes. The skill does not claim to improve requalification lead time, because samples, first article and PPAP "take what they take."